**Choosing the divisor when normalizing Claude's coordinates**

For a scan that a standard-tier Claude model resizes to 924×1307, the right height to divide by is 1307, even though Claude perceives an image 1316 pixels tall. Using 1316 introduces a slight scaling error, as this Python comparison shows:

```python
y = 1307           # bottom edge of the page content
right = y / 1307   # 1.0
wrong = y / 1316   # slightly below 1.0
```

The extra rows are empty. They exist because Claude rounds every image on the Claude API, resized or not, up to a multiple of 28 pixels along the right and bottom, a step called padding.